The message `issuer_url: url must use https scheme` arrives with `400 invalid_request_error`, and its prefix names the field at fault. It comes from URL validation in Claude Platform's Workload Identity Federation. An address Anthropic connects to fails this validation if it lacks `https`, uses a port other than `443` (explicit or default), is an IP literal, or is not a public DNS hostname resolving to public IP addresses. The fields checked this way are `jwks.url`, `jwks.discovery_base` and `issuer_url`.